The "Tool names" row of the `build-mcp-app` skill's directory checklist sets two limits on how tools are named in a remote MCP app submitted to the Claude connector directory. A name may be at most 64 characters long, and it must be written in snake case (words joined by underscores) or kebab case (words joined by hyphens). The checklist is `directory-checklist.md` in the `mcp-server-dev` plugin.